A legal technology engineer is reviewing how Claude hands a lawyer's question to Westlaw, and she wants the exact call and its inputs. In the CoCounsel Legal plugin, the `cocounsel-legal:deep-research` skill starts Westlaw Deep Research with one MCP tool:

```
legal_research_start_deep_research(query, jurisdictions)
```

The `query` parameter is a required string that holds the legal research question. The `jurisdictions` parameter is an optional list of strings with up to 3 entries, for example:

```
["California", "New York"]
```

The call does not return the report. It returns a `conversation_id`, which identifies the research for later calls, and an initial `status`. The report is fetched in a later step of the skill's start, poll, report cycle.